# Questions and answers: verifying a connection to the Claude API

**Can connectivity to the Claude API be tested from code?**
Yes. It can be verified programmatically. The procedure is to create an API key, use it to make a test request to the API, and then check that this request was successful.

**What does the test itself consist of?**
The test is a request to the Claude API made with your own API key. Its result is what tells you whether the connection works.

**Where does the API key come from?**
It comes from the Claude Console. Log in to your Claude Console account and create the key there before attempting the test.

**Is there a ready-made request to copy?**
There is an example to refer to. Anthropic's Getting started documentation shows a request, and that example can be used as the test request.

**How do I tell whether the test passed?**
Examine what the API returned. Verification can include looking at the response status code, reading the response body, and reviewing any error messages.

**Which step is the actual verification?**
The third one. Creating a key prepares you to call the Claude API, and the test request makes the call, while the final step of checking the request's success is where you learn whether you are connected.